**Per-model stability flag for threads: needed?**

*Our router switches between `claude-haiku-4-5-20251001`, `claude-sonnet-5-6` and `claude-opus-5-6`. I was about to add a config column that says whether message threads are beta or stable for each.*

A single setting covers it. Message threads, which hold a conversation on the server so you send only new messages each turn, are in beta on every model that supports them. All three models you named are supported, and all three have that same beta status.

The requirement is therefore uniform: whichever supported model your router picks, a Messages API request with `thread` carries the beta header value `message-threads-2026-08-12`. The status is also beta on all four platforms: the Claude API, Claude Platform on AWS, Claude Models on Google Cloud (Anthropic managed) and Microsoft Foundry.